**Q: I'm new to this. I noticed that a lot of the tools in the Intapp Celeste connector for Claude begin with "dc_". Does it offer anything else, say for companies or research?**

It does. Apart from the tools whose names start with "dc_", such as dc_query and dc_create_record, the Intapp Celeste connector provides seven more, according to its Claude Marketplace listing:

- search_companies
- get_company_by_intapp_id
- search
- get_contents
- find_similar
- answer
- research

Two of these refer to companies in their names: search_companies and get_company_by_intapp_id. The other five are search, get_contents, find_similar, answer and research. Added to the ten "dc_" tools, these seven bring the connector's total to 17.